The error "Agent did not return structured response" in the email-agent demo (Anthropic's claude-agent-sdk-demos repository, TypeScript) means the API response held no `tool_use` content block, the block that carries the structured result a listener script asked Claude for. The lookup that came back empty is this one:

```typescript
response.content.find((block) => block.type === "tool_use")
```

Both the lookup and the thrown error are part of `callAgent`, the method that `ListenersManager` places on each listener's context.